# Dish photos keep getting blocked

Kitchen managers at a restaurant chain complain that Claude refuses every plating photo and plain-text recipe note. The chain's developer had written one rule: refuse any upload without a Microsoft Purview sensitivity label.

That rule runs on the AI security server behind Inference hooks, a Claude Enterprise feature whose file checks (beta) send a file frame before a covered upload is stored or reaches Claude. For images and text files, `sensitivity_labels.type` is `not_applicable`, because Anthropic doesn't read labels from that kind of file. No `labels` or `reason` field comes with it. A file that was read and simply had no label looks different: `found` with an empty `labels` list.

The developer gives these files their own Python branch, following the chain's choice to allow them:

```python
if frame["file"]["sensitivity_labels"]["type"] == "not_applicable":
    verdict = {"action": "allow"}
```